**Any Opus model will do as the fallback for flagged Claude Code requests on Google Cloud's Agent Platform, won't it?**

It has to meet a size requirement. For automatic fallback, where Claude Code re-runs a request that a safety classifier flagged, the fallback model's context window must be at least as large as the session's. On Google Cloud's Agent Platform, Amazon Bedrock, and Microsoft Foundry, Fable models, Opus 5 and later, and Sonnet 5.5 and later all default to the 1M (one million token) context window. For those sessions, pin a fallback that also defaults to 1M. Opus 4.8 in `ANTHROPIC_DEFAULT_OPUS_MODEL` is a suitable choice, and so is Sonnet 5 in `ANTHROPIC_DEFAULT_SONNET_MODEL`. Whichever you pick, use an ID that Claude Code can match to the model.